Before Claude can look up past opportunities or retrieve data about how they closed, it needs a way into the system where those records live. For a sales rep preparing for a deal, that makes connecting the company's CRM (customer relationship management system) to Claude a prerequisite. HubSpot and Salesforce are two examples of such systems. The analysis of comparable deals, and any view of what succeeded in similar cases, depends on this CRM access.